**What `"fast"` commits a server-side fallback entry to**

`"fast"` is the strictest `speed` value for an entry in Claude API server-side fallback, the feature that tries another model after a refusal. The attempt is fast only and never steps down to standard speed. Two failure cases follow:

- The entry's model has no fast mode: the whole request returns a 400 error.
- Your fast mode limit on that model is 0 or already reached: the response is the previous refusal, with no answer from that model.